# Briefing: three requests an administrator may receive in Claude for Government

A team using Claude Desktop and the Claude Code command-line tool on Claude for Government brings three requests. The notes below state what the product permits for each.

**"Let us turn on Automatically approve in Cowork."** That label is Cowork's name for Auto mode, which members can't select by default. Setting **Auto mode** to **Allowed** on the Config page grants the request, and it has wider effects. Code sessions are offered the mode too, and members can switch the command-line tool to it. Unless another mode is chosen, new Code sessions (Claude Desktop 2.9939.2 or later) and new interactive command-line sessions (2.1.283 or later) begin in Auto mode on models that support it. A bypass-permissions mode isn't offered in Cowork.

**"Pre-approve just our build commands for the whole agency."** Chat and Cowork have no way to allowlist single commands. Administrators control **Web search**, **Web fetch**, and **Shell commands** as entire tools: on, off, or approval required. The **Claude Code** section of the Config page offers no allowed-commands list for Code sessions. A Claude Code managed-settings file on the device can hold permission rules that allow individual commands, with one limit: in Code sessions they apply only where the organization's Claude Code settings don't reach.

**"Have Claude save its output to our project folder."** In Chat and Cowork, Claude's file tools write to four kinds of location and nowhere else: attached folders, the session's working folder, memory, and folders listed in **Allowed workspace folders**. The project folder has to be among them.